A coffee roaster's infrastructure engineer is drafting the exact command to run the moment he wipes a bad saved hostname from his cluster. Claude reaches the roastery's wholesale pricing tool through this install, which he manages with plain Helm, not Argo CD.

For a Claude Enterprise MCP tunnel whose server certificate is issued by the setup component, the command is a `helm upgrade` with his recorded chart version and digest, and with `--set setup.force=true` added after `-f values.yaml`:

```bash
helm upgrade mcp-tunnel \
  oci://us-docker.pkg.dev/anthropic-public-registry/charts/tunnel:<chart-version>@<chart-digest> \
  -n mcp-tunnel \
  -f values.yaml \
  --set setup.force=true &&
  kubectl -n mcp-tunnel rollout status deployment/mcp-tunnel &&
  kubectl -n mcp-tunnel get pods -l app.kubernetes.io/component=gateway
```

He prepares it without running it, removes the stored domain, and runs it immediately, because new pods can't start until setup passes. A different install name replaces `mcp-tunnel` throughout. A research preview tunnel must be on release 3.0.0 or later.